# The adapter and renderer boundary in hillclimb reports

The hillclimb eval report tooling turns the results of an iterative evaluation run into an HTML report, and it does so in two stages. An **adapter** reads the run directory, whatever its layout happens to be. A **renderer** produces `report.html`. Exactly one artifact passes between them, a file named `state.json`, so the renderer never needs to understand how a particular run was stored on disk.

That file follows version 2 of the hillclimb state schema and identifies itself with the top-level field `schema: "hillclimb/v2"`. The dialect is JSON, field names are written in `snake_case`, and arrays keep their order.

Three top-level fields are marked required:

- `metrics`, a `Metric[]` describing what each example is graded on.
- `variants`, a `Variant[]` listing the versions being compared. The baseline comes first.
- `examples`, an `Example[]` holding every row in the eval set.

In type notation, the core looks like this:

```ts
{
  schema: "hillclimb/v2",
  metrics: Metric[],
  variants: Variant[],
  examples: Example[],
}
```

Fields that are not marked required are optional, and the renderer adapts to what it receives: present data is displayed and absent data is hidden. A state containing just `metrics`, `variants` and `examples` yields a working report. A fully populated one additionally shows reps, splits, judge explanations, attachments and confidence intervals.